Inside a bike-share company's repository are two features that call the Claude API: a rider support chat and a route-suggestion tool. An engineer starts `/claude-api latency-optimize` without saying which one feels slow, half expecting a long intake questionnaire.

The workflow asks for little up front. Apart from its questions about restrictions (cost, quality, which latency metric, which requests), the first reply carries either no decision for the user or one. The count covers each thing the user has to decide, however the items are numbered.

Only what the request and the repository leave open qualifies. Which workload she means is a fair example here, since the code doesn't answer it. That question goes last, after the findings, and the reading and profiling proceed on a stated default in the meantime.